Vibecode, working with Claude, created the first mobile-native app builder, according to Anthropic's case study on the company. The builder runs on the phone itself, so software development happens 100% via mobile app. The case study says this removed the need for a computer or for coding knowledge, and that no desktop is required.